A product manager who rarely writes code wants to add a numbers expert to the company's internal assistant. She expects to file an engineering ticket, yet all she really needs to supply is what the expert is called, when to use it, what it may use and how it should behave.

In the Claude Agent SDK, those four items make up a subagent, a specialist to which the main agent delegates work. She creates a markdown file such as `.claude/agents/financial-analyst.md`. Its frontmatter, the block of fields at the top, has three fields: name, description and tools. The file also holds the subagent's system prompt.

The description deserves care, because it helps the main agent know when to invoke that subagent. For delegation to work, the main agent's `ClaudeAgentOptions` in Python should also list `"Agent"` in `allowed_tools`.